Two tools, `search_jobs` and `get_job_details`, make up the full tool list of a job-search integration in the Claude marketplace on claude.com. They belong to the integration named Indeed, which can be added to Claude to search for jobs on Indeed and which brings Indeed's job database and company information into Claude conversations.